**Invited at work, signed up with a personal address**

Elena, a translator, gets an email from Claude at her agency address saying a client has given her access to a glossary. Her Claude account is under her personal address, and she wonders whether she needs a second account.

Her existing one will do. The message is an email invitation to a Claude artifact (beta), and it shows the inviter's email address and the access she'll have. She clicks "View invitation" and signs in to her existing Claude account in a web browser, even though it uses a different address. Then she clicks "Accept with this account," the button shown when the signed-in address differs. Someone signed in with the invited address clicks "Accept and open."

If she sees "This invitation isn't available," she should sign in with the address the invitation was sent to.